A product manager added a second opening instruction to his reporting agent by sending just the new message, and the original instruction vanished.

That is how `initial_events` behaves on the Update Deployment endpoint of Claude Managed Agents (`POST /v1/deployments/{deployment_id}`, beta header `managed-agents-2026-04-01`). The array fully replaces the initial events of the deployment, the configured agent instance, so events he wants to keep have to be included again. A valid body looks like this:

```json
{
  "initial_events": [
    {
      "type": "user.message",
      "content": [
        {"type": "text", "text": "Compile yesterday's orders into report.md."}
      ]
    }
  ]
}
```

The array needs at least 1 event and holds at most 50. It cannot be cleared, and omitting the field keeps the existing events.